**If the old code can't run locally, how does `modernize-transform` prove the rewrite matches it?**

With recorded evidence instead of a live comparison. Under the Code Modernization plugin's `modernize-transform` command, when the legacy module cannot build locally, dual execution (running the old and new code side by side) is off the table. The tests then assert against recorded traces and golden-master fixtures: real production outputs, captured reports and examples confirmed by a subject-matter expert (SME). Claude is told to say this both in the plan and in `TRANSFORMATION_NOTES.md`, with wording such as "equivalence is trace-based; legacy was not executable here". The purpose is that reviewers know how strong the proof is.